# Annotated example: a `suspicious` note in `summary.json`

Consider an invented round of `/claude-api hillclimb` on a Claude-powered research agent graded by a model acting as judge. The change was a short edit meant to make the agent save notes to memory more often. The judge's score rose far more than such an edit could plausibly explain, so the round's `summary.json` gained a field (other fields omitted):

```json
{
  "suspicious": "Jump too large for the edit; memory-write rate flat; answers now end with a recap the judge may reward"
}
```

**"Jump too large for the edit."** A gamed LLM judge looks identical to a breakthrough until someone checks. The check is to read a handful of outputs by hand, show them to the user, and confirm that the judge is not rewarding a surface pattern the change happened to introduce.

**"Memory-write rate flat."** Before the loop, a wiring probe established that the memory mechanism can work. The per-round engagement rate is its in-loop counterpart and shows whether the mechanism did work in this round. A score that moves while that rate stands still is probably noise or a harness artifact, and finding out which comes before any further change.

**Why a field and not a chat message.** The value is a one-line string that stays attached to the variant, and the full report viewer displays it as a warning badge. The flow directory (`report.html`, `narrative.md`, the `vN/` files) has to let the user verify a recommendation without the chat history, so the concern belongs there beside the numbers.